**`/security-review` and the Claude Security plugin**

`/security-review` and the Claude Security plugin are the two on-demand security tools in a typical Claude Code stack. `/security-review` makes a one-time, single pass when the user asks for it, and it covers only the changes on the current branch. The Claude Security plugin performs a deep, multi-agent vulnerability scan of a repository or a diff, and its findings and patches are independently reviewed.